**I always thought Claude's fallback after a refusal was an SDK feature. We make plain HTTP calls, so are we stuck building it?**

You aren't. Client-side fallback has the SDK retry, but server-side fallback does the retry inside the same Messages API call, so there is no retry code to write. That makes it a good fit for plain HTTP and for languages without an SDK. It's in beta: include the `fallbacks` field and the `server-side-fallback-2026-07-01` beta with each request.

It also fits three other needs. You may want one request to yield an answer even when the first model declines, you may not want to maintain a list of fallback models (use `"default"`), or you may have tested a specific model and want it to take over.